**Planning the ZDR launch for our customers. In what order do the last steps go, and when can we announce it?**

On Claude Platform, offering zero data retention (ZDR) to your end customers finishes in three steps:

1. Check that ZDR access is on.
2. Mark each eligible end customer on their user profile.
3. Move their traffic to the workspace with ZDR.

The announcement comes after all of that. Don't tell an end customer that ZDR applies until access is on and you have recorded that they're eligible, marked them, and moved their traffic. A customer who is marked but whose requests still run through the old workspace hasn't reached that point.